**Q: Since updating Claude Code, my first request sometimes pauses, and once the session stopped with an error about settings. My company pushes our configuration from the server. Is that related?**

It probably is. Claude Code 2.1.359 (January 5, 2027) changed how startup treats server-managed settings. The first request began waiting up to 30 seconds for server-managed settings that set `ANTHROPIC_BASE_URL`, `ANTHROPIC_API_KEY`, `ANTHROPIC_AUTH_TOKEN` or a cloud provider, which would explain the pause.

The error matches a second change in that release. When server-managed settings set `ANTHROPIC_BASE_URL`, a cloud provider or an API key, sessions began stopping with an error until those settings load. Run `claude --version` to check whether you are on 2.1.359 or later.